A `PreToolUse` hook can answer for the user on Claude Code tools that require user interaction, namely `AskUserQuestion` and `ExitPlanMode`. The hook reads the tool's input from stdin, collects the answer through your own UI, and returns `permissionDecision: "allow"` together with an `updatedInput` holding the answer, so the tool runs without prompting. MCP tools are an exception when their server marks them with `_meta["anthropic/requiresUserInteraction"]`: allowing the call from a hook can't skip that tool's approval prompt, with or without `updatedInput`.